Compliance with HIPAA stays the responsibility of the organization that uses Claude, even after the product has been set up for it. What Anthropic provides is a product configured to support that organization's HIPAA obligations under the Business Associate Agreement (BAA) between the two parties. A Claude product configured in this way is described as "HIPAA-ready."